**Q: Ramp and Expensify card charges: does ap-processor queue a payment for those?**

No. The coding rules of the ap-processor skill, in Anthropic's small-business plugin, treat a card charge from Ramp or Expensify as already paid. Claude is told to code the charge, meaning assign it to the right account, class and job, and not to stage a payment for it. The reason is stated plainly: paying it again is a real duplicate payment. These card charges are listed among the categories that routinely go wrong, alongside items such as vendor deposits and credit memos.